**Q: My old script sends `Authorization: Bearer $ANTHROPIC_API_KEY`. I figure that line stays when I move my vault credential updates to Google Cloud (Anthropic managed), since it's Bearer auth there too?**

The header name and the Bearer scheme stay, but the value changes. The Update a Credential example for Google Cloud (Anthropic managed) sends a Google access token from application default credentials, not an Anthropic API key. It gets the token from the `gcloud` command line inside the header itself:

```bash
-H "Authorization: Bearer $(gcloud auth application-default print-access-token)"
```

The shell runs `gcloud auth application-default print-access-token` and inserts its output after `Bearer`. The `$ANTHROPIC_API_KEY` version belongs to the example for `https://api.anthropic.com`.

Your URL needs updating as well, since the Google Cloud request goes to `https://claude.googleapis.com` with your project and workspace in the path. The endpoint is in beta, and the request keeps `anthropic-beta: managed-agents-2026-04-01`.